**Keeping MCP tool lists cacheable**

Clients of the Model Context Protocol (MCP) cache the list of tools that a server offers, and those tools may also be placed in a language model's context, where prompt caching comes into play. Reliable client caching and better LLM prompt cache hit rates both follow when an unchanged set of tools comes back in an unchanged sequence from one request to the next. MCP 2026-07-28 recommends this at the SHOULD level for servers and calls it returning tools in a deterministic order.